**Allowlist mode for an MCP toolset (Go, beta)**

Allowlist mode turns an MCP server's tools off by default and switches on only the ones named. In Anthropic's Go SDK it is configured on `anthropic.BetaMCPToolsetParam`, part of the Claude API's beta MCP connector: `DefaultConfig` sets `Enabled` to false, and `Configs`, a map keyed by tool name, sets `Enabled` to true per tool.

```go
{OfMCPToolset: &anthropic.BetaMCPToolsetParam{
    MCPServerName: "my-server",
    DefaultConfig: anthropic.BetaMCPToolDefaultConfigParam{Enabled: anthropic.Bool(false)},
    Configs:       map[string]anthropic.BetaMCPToolConfigParam{"search_tickets": {Enabled: anthropic.Bool(true)}},
}},
```